**Shadow tokens for MCP Apps in Claude**

Shadow tokens provide drop-shadow values to MCP Apps, which are interactive interfaces that appear within Claude's conversational flow. They belong to the style variables, the CSS custom properties that the host client supplies automatically. Four shadow tokens exist: `shadow-hairline`, `shadow-sm`, `shadow-md`, and `shadow-lg`. The hairline token holds one shadow, while the other three each hold two layered shadows.